A TypeScript developer working on a podcast show-notes generator has logging and request annotation wrapped around every Claude call. She now wants to supply her own `fetch` to the Anthropic client and worries that doing so will skip that code. Her plan is to copy the logging into the new `fetch` as insurance.

The copy isn't needed. Her logging and annotation are SDK middleware, code that the Anthropic SDK runs before the HTTP client sends a request and after it receives the response. Setting a custom HTTP client does not bypass middleware. Each middleware runs its "before" code, the part ahead of `next(request)`, and only when all of them have done so does the request reach the HTTP client.

Her custom `fetch` therefore receives the request as the middleware left it. The same holds for other custom clients, such as Python's `http_client` or Go's `option.WithHTTPClient()`.